Legacy Zero Data Retention (ZDR) changes what to do when the Claude Console won't let you select the **Enterprise Frontier Safeguards** card during workspace creation. An organization with that arrangement on Claude Models on Google Cloud (Anthropic managed) shouldn't create the workspace. It should check whether its storage bucket passed **Test setup** and, if the bucket did, contact its Anthropic account team. Enterprise Frontier Safeguards is in beta.